A front desk supervisor at a fitness studio is writing a cheat sheet for new staff on which calendar chores they can hand to Claude. The studio runs on GoHighLevel, and she wants a complete list of what comes in the package.

The Appointment Booking for GoHighLevel plugin from MakeBox includes eight skills, each a named task:

- `show-schedule` shows today, tomorrow or this week.
- `find-free-times` finds open times for a customer.
- `book-appointment` books a visit.
- `move-or-cancel-appointment` reschedules or cancels one.
- `confirm-visits` checks which coming appointments are confirmed.
- `handle-no-shows` lists customers who missed their appointment.
- `block-time-off` closes hours or days to booking.
- `more-gohighlevel-tools` reads or changes other parts of GoHighLevel.

She notes on the sheet that booking, moving, cancelling, blocking time and sending confirmation texts all happen after approval.